**Upgrading Sonnet 5.5 to 5.6 with compaction turned on**

*Surely a newer Sonnet has compaction everywhere the older one does? We're on Amazon Bedrock, the regular one.*

Not on that platform. Amazon Bedrock (the listing separate from bedrock-runtime) has Messages API threshold compaction for Claude Sonnet 5.5, but Claude Sonnet 5.6 is missing from it. Four other models share the gap: Claude Opus 5.6, Claude Opus 4.6, Claude Sonnet 4.6 and Claude Fable 5.2.

Those five do support this beta feature, which summarizes older context at a token trigger, on the Claude API, Amazon Bedrock (bedrock-runtime), Claude Platform on AWS, and Claude Models on Google Cloud (Anthropic managed). To pair Claude Sonnet 5.6 with compaction while staying on AWS, look at bedrock-runtime or Claude Platform on AWS.